# Questions new users ask about Claude Managed Agents sessions

**How is a session different from an agent?**
An agent and an environment are separate resources, each created on its own. A session points at one of each: it is an instance of that agent inside that environment. The session is the piece that keeps conversation history from one interaction to the next.

**What is the minimum needed to create one?**
Two IDs are required, one for the agent and one for the environment. In Python, where `client` is the SDK client and `agent` and `environment` were created earlier:

```python
session = client.beta.sessions.create(
    agent=agent.id,
    environment_id=environment.id,
)
```

**Which version of the agent does that call use?**
It uses the latest one. Agents are versioned, and a plain string ID in `agent` selects the newest version for the session being created.

**Is the feature generally available?**
No, it is in beta, and the beta header is `managed-agents-2026-04-01`. The beta covers four platforms: the Claude API, Amazon Bedrock, Claude Platform on AWS, and Claude Models on Google Cloud (Anthropic managed).

**Will the same code run on Amazon Bedrock?**
Do not assume so. Most of the standard session samples have to be changed for Bedrock, and some parts of the general session guidance do not apply there. The Bedrock-specific material, Claude Managed Agents for Amazon Bedrock, comes first.

**What happens to a transcript when the work ends?**
It stays. Sessions hold state, and a transcript persists until you delete it. Sessions are not eligible for zero data retention (ZDR). The one exception is self-hosted Managed Agents under Legacy ZDR.